Getting Claude Code cloud sessions to compact at a preferred size means storing that size on a claude.ai account, per model. A subscriber who is signed in does this with a command such as `/autocompact 500k`, issued from claude.ai/code, the Desktop app, VS Code or a terminal. It has to be run outside any project thread and in a session without the `CLAUDE_CODE_AUTO_COMPACT_WINDOW` environment variable. For VS Code and terminal use, feature-flag fetching must be on and the version must be at least v2.1.340.